A project lead uses Claude Code to pull tickets from his team's issue tracker, which is connected as an MCP server, an outside tool linked through the open MCP standard. One morning the tracker stops answering, and he reaches for `/login` out of habit.

The command he needs is `/mcp`. When an MCP server needs a fresh sign-in or wider permissions, Claude Code says so and names that command:

```
MCP server "<name>" needs you to sign in again (run /mcp to re-authenticate)
MCP server "<name>" needs additional permissions (scope: "<scope>") — run /mcp to re-authenticate
```

In the first case the server wants him to sign in again. In the second it wants an extra scope, meaning a named permission, which the message shows in place of `<scope>`. Either way, he runs `/mcp` in Claude Code to re-authenticate with the server shown as `<name>`.